Fixing the OAuth callback port for a Model Context Protocol (MCP) server in Claude Code doesn't require your own client ID. You can pin the port and let dynamic client registration set up the client automatically, or pin it while supplying pre-configured credentials through `--client-id`. Both cases, for HTTP and SSE transports only, use the `--callback-port` flag of `claude mcp add`. This example passes no client ID:

```bash
# Fixed callback port with dynamic client registration
claude mcp add --transport http \
  --callback-port 8080 \
  my-server https://mcp.example.com/mcp
```